**Troubleshooting: the Claude Code iMessage channel does not start**

The iMessage channel is a Claude Code plugin, in research preview and macOS-only, whose MCP server pushes text messages into an open session.

*Symptom: the server exits immediately with `authorization denied`.*
The server cannot read `~/Library/Messages/chat.db`, the Messages database that macOS protects. On the first read, macOS normally asks for access and you click **Allow**. That prompt carries the name of whichever app launched Bun, the runtime for the plugin, so expect to see Terminal, iTerm, or your IDE. If the prompt never appeared or you clicked Don't Allow, open **System Settings > Privacy & Security > Full Disk Access** and add your terminal by hand.

*Symptom: the plugin is installed, but texts never reach the session.*
Installing is only part of the setup. Exit Claude Code and relaunch it with the channel enabled:

```bash
claude --channels plugin:imessage@claude-plugins-official
```

Then, at the Claude Code prompt, start the server with Full Disk Access:

```
/mcp reconnect plugin:imessage:imessage
```

Success looks like `Reconnected to plugin:imessage:imessage`.

*Symptom: a warning appears on the startup screen.*
A launch with `--channels` prints a channels notice saying that messages from the named plugin inject directly in this session. A warning line beneath that notice names the problem when the plugin isn't installed or isn't on the approved allowlist.

*Symptom: no channel works at all.*
Check the account. Channels need Anthropic authentication through claude.ai or a Console API key and feature-flag fetching left on. They are not offered on Amazon Bedrock, Google Cloud's Agent Platform, or Microsoft Foundry, and Team and Enterprise organizations must enable them first.